**What will Claude show me first when I come back to plan more social posts?**

Anthropic's social-content-engine skill, in the Small Business plugin, tells Claude to open the existing content calendar first on every run and show three things before proposing anything new: what has been published since the last run, what is still scheduled, and the date where the gap with nothing drafted begins. The skill's own example looks like this:

```
Published since last run:   6 posts (Jun 2 – Jun 24)
Still scheduled:            4 posts (through Jul 6)
Gap starting:               Jul 7 — nothing drafted
```

The third line carries particular weight, because the skill says owners judge it on whether that gap is shrinking.